Last Monday a school district's IT coordinator finished connecting Claude to staff Microsoft accounts. Now a vice principal reports that one request stopped with a permission error, and the coordinator has been guessing at what Microsoft approved.

On Team and Enterprise plans, Claude can check this directly. The Microsoft 365 connector has a permission check that looks at which Microsoft permissions the tenant, the district's organization in Microsoft Entra, has approved. It matters because each connector tool works only when its permission is approved. The check belongs at two moments: right after setup, and again whenever a tool fails with a permission error. The coordinator, as an Owner, finds it under **Organization settings > Connectors**, in the **Microsoft 365** row's **See details**, by selecting **Test permissions**.